**Questions and Answers: Which Zoom Classic Scope Covers This API?**

The answers follow the classic OAuth scopes reference in the Zoom plugin of anthropics/knowledge-work-plugins. A scope is a named permission that gives a Zoom app access to its associated APIs.

**Which scope lists webhook logs?**
Get webhook logs is one of five APIs under `marketplace_app:read` ("View your marketplace app information"). The other four get information about an app, get a user's app requests, validate an app manifest, and export an app manifest from an existing app.

**How does an app read a user's custom field values?**
Either `marketplace_custom_fields:read` or `marketplace_custom_fields:read:admin` applies. Both read custom field values, and the only API under each is Get user's custom field values.

**Where are entitlements found?**
Two scopes view entitlements: `marketplace_entitlement:read` and `marketplace_entitlement:read:admin`. Get app user entitlements and Get a user's entitlements appear under both.

**What changes a mailbox's vacation response or delegates?**
`mail:write` and `mail:write:admin` both list updating the vacation response setting and granting or revoking delegate access. They also cover creating and deleting email filters, and creating, updating, patching and deleting labels.

**Can one scope handle registration, polls and surveys for a sub account's user meetings?**
Yes, `meeting:master` covers all three. Its registrant APIs add, get, list and delete registrants, update their status, perform batch registration, and list and update registration questions. Its poll APIs create, get, list, update and delete polls, and include batch creation. For surveys, the operations are get, update and delete.